**Worked example: replacing the sample server API key on Kubernetes**

A team runs self-hosted Claude Managed Agents 0.17.0 on Kubernetes, managed by Argo CD, and its server API key is still `<pick-a-strong-server-api-key>`. The key has to be replaced on the running release before the upgrade, with no session running.

The operator begins by disabling automated sync in Argo CD. With sync on, the tool can revert the changes and restart components that were stopped on purpose.

Next she stops the clients and the team's own workers, then waits 1 minute longer than `sandbox.idleTimeout`. The pause lets sandboxes save their memory store files. The team uses the default, so the wait is 6 minutes. On 0.15.0 or earlier the default wait would be 31 minutes.

She generates the key:

```bash
openssl rand -hex 32
```

The result goes into `CMA_SERVER__API_KEY` in the `cma-server-keys` Secret, which is called `cma-onprem-server` where objects have the earlier names. She edits that single value, since the encryption key lives in the same Secret.

A restart erases the logs, and they are needed to check for misuse, so she saves them:

```bash
kubectl -n cma-server logs -l anthropic.com/role=server --prefix --tail=-1 > incident.log
```

She scales the server's Deployment to zero, waits for its pods to disappear, and scales it back up. The clients receive the new key, and she starts them and the workers again.

Someone may have used the sample key, so she revokes environment keys that nobody recognizes and inspects agents and vault credentials for changes. Sync stays off until everything is running and what Argo CD deploys from matches what is deployed.